A startup CTO sees her review bill climbing. Each time Claude pushes a small fix to a pull request, another paid automated review seems to follow.

That is the default when PR Steward and Code Review are both on: each push from PR Steward, the Claude feature that commits fixes to pull requests, can start a billed review. The **Skip reviews of Steward's own pushes** switch on the **Claude Ship** page has Code Review skip those pushes, so she pays for fewer reviews.

The saving carries a risk. PR Steward's commits can merge unreviewed, because a required **Claude Code Review** check still passes. Before turning on the switch, she uses GitHub branch rules to require an approval after each push, by dismissing stale approvals on new commits or requiring approval of the most recent push. Since her team uses Claude Approvals, she also checks whether its policy allows merges without human review.